**Why the better TypeScript design lost**

Grep-parity and the reuse of scenarios both rely on a port exposing the same names and classes as the original. For that reason a redesigned API lost even though it was conceded to be better greenfield TypeScript design. The redesign belonged to Translation B, the scratch-baseline port of toml 0.10.2's encoder. The rulebook disallows that kind of improvement in S0 (one class becomes one class), and S4 holds names exact apart from case convention. The run1-toml difference report in Anthropic's code-migration-kit-with-claude-code therefore scored the API surface "rulebook right", with the qualifier "for this migration's purpose".